**Q: New to Claude here. Where in the app do I go to ask Anthropic for help?**

Log in to your Claude account and click your initials or name in the lower left corner. Select "Help," then "Get help." In the support messenger you can search help resources or chat with Fin, Anthropic's AI support bot.

To start a chat, click "Send us a message," click "Accept," and pick your issue from the available options. Depending on the issue, you may be prompted for more details. If you are on Pro, Max or Ultra, or you own a Team or Enterprise plan, Fin passes the inquiry to the human Product Support team when it needs additional investigation or their input. Their reply arrives in the same conversation, with a copy by email.